`user.define_outcome` is one of the two event types, alongside `user.message`, that Claude Managed Agents (beta) allows in `initial_events`, the array of events sent when a session is created. Its acceptance conditions there are the same as when it is sent to an existing session. In a create request, the list may contain only one such event and that event needs a `rubric`; otherwise the request is rejected with a 400 status.